**Q: My understanding is that the Credit Karma plugin for Claude just lists generic credit factors and says nothing about my own standing. Correct?**

No, its description goes further than that. According to the Intuit Credit Karma listing in the Claude marketplace, the plugin lets you "see how you're rated on each" of the key factors affecting your credit score. Those factors include payment history, credit utilization, credit age, credit mix, new credit inquiries, and total accounts. The listing gives the reason for the per-factor ratings as well: they are there "to help you take action toward improving your credit."